**Standard entry format of the journal-entry skill**

The `journal-entry` skill in Anthropic's finance plugin tells Claude to present each entry in a standard format. A header gives type, period, preparer and period end date, followed by a table, supporting detail and a reversal line:

```
Journal Entry: [Type] — [Period]
Prepared by: [User]
Date: [Period end date]

| Line | Account Code | Account Name | Debit | Credit | Department | Memo |
|---|---|---|---|---|---|---|
| 1 | XXXX | [Name] | X,XXX | | [Dept] | [Detail] |
| 2 | XXXX | [Name] | | X,XXX | [Dept] | [Detail] |
| | | **Total** | X,XXX | X,XXX | | |

Supporting Detail:
- [Calculation basis and assumptions]
- [Reference to supporting schedule or documentation]

Reversal: [Yes/No — if yes, specify reversal date]
```